**Q: My records are spread over four different patient portals. Can Claude actually see them all, or do I have to paste things in?**

You don't have to paste them. The HealthEx connector links Claude to your own health records and securely pulls data from all your care providers into one place. It works through Claude's support for remote connectors. Once it's connected, Claude can summarize your health, explain lab results, help you prepare for an appointment, and guide daily routines. Typical prompts include "Show me a summary of my health records," "Help me understand my most recent lab results," "What questions should I ask my doctor at my next visit?" and "What types of exercise would be best for me?"